**A channel has an unexpected setting in Claude Tag: where did it come from?**

An administrator sees a setting in a Slack channel and can't tell what supplies it. The Claude Tag API, a beta that Claude Enterprise organizations alone can use, has a way to see every setting together with its origin, which answers both "what is in effect here?" and "what is its source?". To get that view, read what applies in the channel.